**Getting one desktop action per turn**

What if your executor handles a single click or keystroke, reports the result to the Claude API, and only then accepts more work? A response holding several computer use calls doesn't suit that design. You can ask for at most one member call of the `computer_toolset_20260801` toolset in each turn. The control sits in the request's `tool_choice` rather than in the toolset entry: give `disable_parallel_tool_use` the value `true`.